Conway's law is at work, Anthropic says, when enterprises give each team or problem type its own subagent and the agent architecture becomes a copy of the org chart. Its October 22, 2026 article on folding subagents says this happens too often. Typically each capability is owned by a separate team, each team builds its own agent, and a central platform team builds an orchestrator on top. The result can take several structures, including orchestrator-subagent or a single agent with specific agents exposed as MCP tools.